# Spot the bug: a screenshot-driven agent written for Claude Opus 4.1

The Python helpers below are application code from an agent that now calls Claude Opus 5.6. Find the problems before reading the answers.

```python
LONG_EDGE_LIMIT = 1568      # used to rescale bounding boxes
VISUAL_TOKEN_LIMIT = 1568

def needs_status(tool_calls_done):
    return tool_calls_done % 3 == 0

def find_label(labels, wanted):   # wanted is a string tool parameter
    return [label for label in labels if label == wanted]

handoff = "Skip the settings screen."   # system message after tool results
```

**The two constants.** Claude Opus 5.6 applies high-resolution image support automatically. Its limits are 2,576 pixels on the long edge and 4,784 visual tokens, where Claude Opus 4.6, 4.5 and 4.1 had 1,568 for each. Rescaling points or boxes with the old values can give wrong coordinates.

**`needs_status`.** A forced schedule should go. Claude Opus 5.6 reports progress on its own during long agentic tasks, so code from Claude Opus 4.6, 4.5 or 4.1 should prompt for progress updates instead.

**`find_label`.** After a move from Claude Opus 4.1, string parameters keep their leading and trailing newlines. An exact comparison can miss when `wanted` ends in one, so check tools like this.

**`handoff`.** Claude Opus 5.6 might ignore a decision or handoff note placed in a system message right after tool results. Start the message with an introducing line, such as "A decision about the next step follows."

**Outside the snippet.** Two more checks apply. When Claude Opus 5.6 answers through a tool, such as one that messages the user, its response to the tool result might contain no `text` block, so test for the block first. Thinking blocks from earlier turns, which Claude Opus 4.1 strips, now stay in context and count as input tokens.